An integration consultant has just received credentials for a new client's CRM. Before building anything, he wants to learn which API releases the client's system accepts and whether his access token works. The Salesforce REST API reference in Anthropic's claude-tag-plugins repository lists two discovery calls for this. `GET /services/data/`, with no version segment, lists every API version that the org (the client's Salesforce instance) supports. He picks a version from that list and calls `GET /services/data/vXX.0/`, which lists the resources available for that version. The reference describes this second call as a good authentication sanity check. With `v66.0`, the version that the reference uses, the two calls look like this:

```
GET /services/data/
GET /services/data/v66.0/
```